The Workload identity page of the Claude Console (`platform.claude.com/keys/workload-identity`) is where Workload Identity Federation (WIF) gets configured for Kubernetes. Clicking **Connect workload** and choosing the **Kubernetes** tile starts a wizard, which registers the issuer, creates a service account and creates a federation rule. You can send identical values to the Admin API as an alternative. Setup requires permission to create service accounts, federation issuers and federation rules in your Anthropic organization.